Asking a person and applying an in-house rule are both valid ways to settle a Claude Managed Agents tool call that paused for permission. Whichever you pick, a run that nobody is attending should deny. In Go, that policy lives in a function the developer writes, taking an `anthropic.BetaManagedAgentsStreamSessionEventsUnion` (Anthropic Go SDK, beta namespace) and returning `bool`. The streaming pattern names it `approve` and passes it the current event. This version uses a rule based on the tool name:

```go
func approve(e anthropic.BetaManagedAgentsStreamSessionEventsUnion) bool {
    use, ok := e.AsAny().(anthropic.BetaManagedAgentsAgentToolUseEvent)
    return attended && ok && allowedTools[use.Name] // your own flag and map
}
```